Every seasonal collection at a fashion label has its own claude.ai project. The developer's lookbook archive files cloud conversations by project and sends anything without one to a "loose ideas" bin, where work from a removed collection has turned up.

The Compliance API's remote session list (`GET /v1/compliance/apps/sessions/remote`, Claude Enterprise) gives the project in `claude_project_id`. The ID begins with `claude_proj_`, or with `chan_` in the new projects experience, whose sessions have the `product_surface` value `claude_projects`. The archive should accept both prefixes.

A `null` normally means the session is not in a project. It can also appear on a session that remains after its project in the new projects experience is deleted, which can explain the strays. The value must come from the list, because the transcript response always has `claude_project_id` as `null`.